**Starting background processes through the company's launcher**

Sofia runs endpoint tooling, and her team has a program that sandboxes whatever it starts. She needs Claude Code's background sessions to start through it as well.

The Claude Code setting for this is `processWrapper`. It prefixes the supervisor (the per-user process that hosts `claude agents`, `--bg`, and `/background` sessions), its workers, and certain other background processes with the corporate launcher.

An equivalent environment variable exists, `CLAUDE_CODE_PROCESS_WRAPPER`, and it takes precedence when both are set. If the two name different launchers, the variable's launcher is the one used. Sofia must deliver the variable through managed settings or `~/.claude/settings.json`, not a shell export, because the supervisor inherits the environment of whichever shell starts it first.

After deployment, `claude daemon stop --any` lets the next `claude agents` or `--bg` start a supervisor that honors the launcher.